Activity Feed records in the Compliance API are retained for 6 years, a period that Anthropic controls. An organization whose legal-hold or audit horizon runs longer than 6 years for activity metadata or for local session transcripts (sessions on users' machines) needs its own copy. In that case, export Activity Feed pages and local session transcripts to your archive as you ingest them.